Fixing a long-running agent's behavior by adding a rule to its system prompt may succeed at first and then fade. An instruction of the form "when X happens, make sure you do Y" will probably be ignored eventually, along with every other word in that prompt, as the agent keeps running. That warning came from Outtake's Jack Hayford in Anthropic's July 22, 2026 article on the Recon Agent, the company's Claude-based cyber investigator. He limited it to long-running agents that grow complicated over time and summed it up in three words: "prompts are suggestions."